The `thinking` parameter can be left out of a Claude API request to Claude Opus 5, but its absence is not an off switch. Claude Opus 5 has thinking on by default, so a request without the parameter runs with adaptive thinking. Disabling it takes the explicit form below, which Claude Opus 5 accepts only when `effort` is `high` or lower; at `xhigh` or `max` it returns a 400.

```json
{
  "thinking": {"type": "disabled"},
  "output_config": {"effort": "high"}
}
```